**Frame rate and format limits for Zoom RTMS video**

Five frames per second is the most that Zoom RTMS video allows in JPG or PNG; a higher rate, up to 30, is left to H.264. Those formats are set through `codec` as 5 (JPG), 6 (PNG) and 7 (H.264), and the rate through `fps`, whose minimum is 1. Picture size is chosen with `resolution`: 1 for SD, 2 for HD, 3 for FHD and 4 for QHD. To follow a single active speaker, `data_opt` is 3, and raw video is `content_type` 3 (RAW_VIDEO). The partner-built Zoom plugin (anthropics/knowledge-work-plugins) documents these as RTMS video parameters in its manual WebSocket example.

```javascript
{ content_type: 3, codec: 5, resolution: 2, fps: 5, data_opt: 3 } // JPG at its 5 fps maximum
```